The General Legal connector for Claude requires an account with the law firm General Legal. A user who already has one signs in with it, and a user without one can create it while connecting. General Legal's listing in the Claude marketplace also states who can see uploaded material: "Your documents are only visible to your own organization."